**Choosing a cross-region inference profile for Claude Code on Bedrock**

On Bedrock, Claude Code derives a cross-region inference profile from `AWS_REGION`. If you want a particular profile instead of that derived one, there is an environment variable for the purpose, introduced with version 2.1.224 on August 7, 2026. It makes Claude Code favor the profile you specify over the `AWS_REGION`-based choice, and it is called `ANTHROPIC_BEDROCK_REGION_PREFIX`.